Validating origins, validating the signatures on webhooks, and keeping scopes to least privilege are the three ways to secure a Zoom Phone integration that the Zoom plugin for Claude lists. They appear together as the security hardening step that closes the lifecycle pattern of the plugin's `build-zoom-phone-integration` skill, kept under the partner-built folder of Anthropic's knowledge-work-plugins repository.